**Why does a GitLab update event show only some settings?**

*I thought `gitlab_configuration_updated` would be a complete before-and-after snapshot, but one of ours has no port values at all.*

It records changes, not a full snapshot. In the Claude Compliance API feed (`GET /v1/compliance/activities`), `gitlab_configuration_updated` (object `GitlabConfigurationUpdated`) is written when an organization admin updates a self-managed GitLab configuration. Old and new values come in pairs: `previous_display_name` with `display_name`, `previous_is_active` with `is_active`, and `previous_port` with `port`. A pair is recorded only for a setting that the update changed. If the admin renamed the configuration and left the port alone, you get the display name pair and no port pair.